**Bounded starter prompts for Claude Tag**

Two starter prompts for Claude Tag in Slack keep the scope or output small enough to judge easily. The first is a discovery task:

```text
@Claude learn what you can about my role from this workspace, then tell me three tasks you could take off my plate this week.
```

Asking for three tasks produces a list that takes about ten seconds to evaluate and can be reused as a menu of next tasks. The second is low stakes:

```text
@Claude catch me up on this channel since Monday.
```

"Since Monday" bounds the work, and someone who was present can grade the result.